**Practice problems: what fallback credit changes on a Claude API bill**

Background: fallback credit is a beta Messages API feature. A refusal returns a token, and a retry on another Claude model that includes the token receives a discount on prompt caching.

**Problem 1.** A conversation is already cached. Why would a retry on a different model pay for a cache write?

*Answer.* Prompt caches are kept per model. The fallback model has to write the conversation to its own cache, and writes are priced above reads.

**Problem 2.** Assume 100,000 cached tokens and a fallback model whose input price is $5 USD per million tokens. Re-caching costs $0.625 USD without the token and $0.05 USD with it. How much is saved, and can the $0.05 figure be reused for any model?

*Answer.* The saving is $0.575 USD. The figure can't be reused, because cache read prices vary from model to model.

**Problem 3.** Which charges does the token leave alone?

*Answer.* The refusal is billed normally, and so are the retry's other tokens. Only the portion that the first model read from its cache moves to the read price.

**Problem 4.** An application uses server-side fallback and never touches `fallback_credit_token`. Is it missing the discount?

*Answer.* No. Server-side fallback applies the credit automatically, and client-side fallback does too. Redeeming the token by hand is for custom retry logic.

**Problem 5.** A service sends its requests with Resumable Messages. How does it get the credit?

*Answer.* It retries on the other model with the resumption token, which grants the same credit. A request with `resumption` turned on can't send `fallback_credit_token`.